Regulators scrutinize blanket exemption claims, so a list of possible grounds for withholding data needs a lawyer's review before anyone asserts it. To make that status visible, every suggested exemption is labeled with a note that opens "proposed — requires attorney review before asserting." and ends "the attorney narrows this list; the skill does not." This label is required by `dsar-response`, the skill for answering Data Subject Access Requests in the privacy-legal plugin of Anthropic's claude-for-legal repository.